**Q: I'm writing error handling for our script that creates federation rules through the Claude API. I assumed the HTTP status was all I'd get to branch on. Is there something more precise in the body?**

There is. On `POST /v1/organizations/federation_rules`, an endpoint-specific code is delivered as the value of `error.details.error_code` in the response body. The one listed for Create Federation Rule is `sandbox_egress_restricted`, which is paired with HTTP status 403.

Your handler needs two paths. The first reads `error.details.error_code` and matches it against that code. The second deals with the Claude API's general HTTP errors, which any method can return, this one included. The endpoint also uses 400 for invalid issuer or service account references and 409 for a duplicate rule name.